**Q: Reviewing a teammate's pull request for Claude computer use. The tool entry has only a `type`. Did they forget half of it?**

Probably not. If the type is `computer_toolset_20260801`, the entry is complete:

```json
{"type": "computer_toolset_20260801"}
```

This is the computer toolset, the current request shape for letting Claude operate a desktop through the Claude API. It is one entry in `tools`, with no `name` and no display dimensions. The toolset is generally available (GA), so the request carries no beta header either. The only addition is an optional `configs` map for turning member tools off.

The fields you expected, `name: "computer"`, `display_width_px` and `display_height_px`, belong to the earlier `computer_20251124` tool, which is a beta.